**A 30-second wait for Zoom SDK authentication**

Thirty seconds, timed with `std::chrono::steady_clock`, is how long the Zoom plugin's Windows Meeting SDK example (anthropics/knowledge-work-plugins) waits for the authentication callback. Every iteration runs `PeekMessage`, `TranslateMessage` and `DispatchMessage` so the callback can be delivered, then sleeps 100 milliseconds to keep the CPU from spinning. Before waiting, the JWT goes into `AuthContext.jwt_token`, and any `SDKAuth` result other than `SDKERR_SUCCESS` returns false at once. The function is `AuthenticateWithMessageLoop`.

```cpp
AuthContext context;
context.jwt_token = jwt;
if (authService->SDKAuth(context) != SDKERR_SUCCESS) {
    return false;
}
// inside the wait loop, after pumping messages:
if (elapsed >= 30) {
    std::cerr << "Authentication timeout" << std::endl;
    return false;
}
std::this_thread::sleep_for(std::chrono::milliseconds(100));
```